**Python, `anthropic` library. How do I print Claude's text as it arrives instead of waiting for the whole reply?**

Use streaming, which delivers the response piece by piece. The evaluation set in the Claude Cookbook's Retrieval Augmented Generation guide (July 2, 2024) gives two steps for text responses. First, call the `client.messages.stream()` method to start the request. Second, iterate over the `stream.text_stream` attribute, which gives you the response's text as it streams:

```python
# stream comes from client.messages.stream()
for text in stream.text_stream:
    print(text)
```

Note that `text_stream` is an attribute, so you loop over it without calling it.